**Preventing a repeat of a tool call in a fresh sandbox**

To keep a tool call from running a second time on self-hosted Claude Managed Agents, the order of actions matters. Killing the sandbox alone isn't enough, since a new sandbox can run the same call again. Imagine a suspicious shell command that you want ended for good: before running any command that stops the sandbox, pause the agent that the session itself belongs to, even if that agent is a coordinator.